Marcus runs platform engineering at a company whose general tooling plugins live on GitHub, while the security group keeps its own plugins on an internal git server. He wants developers to get both collections in Claude Code from one file.

One `extraKnownMarketplaces` block in `settings.json` registers both plugin marketplaces, each under its own name:

```json
{
  "extraKnownMarketplaces": {
    "acme-tools": {
      "source": {
        "source": "github",
        "repo": "acme-corp/claude-plugins"
      }
    },
    "security-plugins": {
      "source": {
        "source": "git",
        "url": "https://git.example.com/security/plugins.git"
      }
    }
  }
}
```

The doubled word is intentional. The outer `source` is an object describing the location, and the inner `source` is a string naming its type. The `github` type takes `repo`, and the `git` type takes `url`. If Marcus commits this to a repository's `.claude/settings.json`, it applies only after each developer accepts the workspace trust dialog for that folder.